**First thing to compare when an STS token exchange fails**

If the Claude API rejects a token from AWS STS `GetWebIdentityToken` during Workload Identity Federation, compare two URLs. One is the account's STS issuer URL, shown in the AWS console under **IAM > Account settings** as **Get Token Issuer URL**. The other is the `issuer_url` on the federation issuer registered with Anthropic. Only an exact match is accepted. A difference between them is an `iss` mismatch, which causes more of these failures than any other AWS-side problem.